**`allowedWorkspaceFolders` on SSH hosts (Code in Claude Desktop)**

`allowedWorkspaceFolders` became stricter on SSH hosts in Claude Desktop v3.6556.1 (2026-10-22), for Code. An entry is left out, and allows nothing, unless it is a full path for that host with no `..` in it. That means `~/work` and not `work`, and on Windows `C:\work` and not `\work`. A symbolic link listed inside another listed folder is left out too, so list the folder that the link points to.